Yuki is a translator at an agency that uses Claude for Work. She rates responses often, clicking thumbs down when an idiom comes out wrong, and she once sent Anthropic a bug report. She assumes that these submissions follow the same 30-day timeline as a deleted conversation.

Feedback has its own retention period. When a user of an Anthropic commercial product gives feedback to Anthropic, for example through the thumbs up/down button or by sending a bug report, Anthropic retains the data associated with that submission for 5 years. A thumbs up counts as feedback just as a thumbs down does. The 30-day figure that Yuki had in mind describes how soon a deleted conversation leaves Anthropic's back-end storage systems; for her ratings and her bug report, 5 years is the number to remember.